Scanning a small scope at medium effort with the Claude Security plugin for Claude Code can send out a single researcher rather than running the full matrix of components. According to the plugin's report spec, the result is fast and targeted and its findings still go through the verification panel, but it is not an exhaustive read, and the report has to disclose the shortcut. The run is marked by `coverage.collapsed` being set to `"small-scope"`.